**If I paste a bad token when adding a credential to a Claude Tag Bundle, the create call will catch it, won't it?**

It won't check the token against the service. Create Bundle Credential, part of the beta organization API, adds the credential to the Claude Tag Bundle without trying the secret against the service it is for, so a successful response does not show that the secret works. The call is a POST to the Bundle's credentials path:

```
POST /v1/organizations/claude_tag/bundles/{bundle_id}/credentials
```

You also can't read the secret back afterward to look for a typo, because no response returns it.